Anthropic's feature eligibility table sets the scope of legacy zero data retention (Legacy ZDR) for Claude in Microsoft Foundry: the features it marks as eligible are the ones Legacy ZDR covers. The table doesn't settle availability, so check "Feature support on Claude in Microsoft Foundry" to see which eligible features Foundry offers. Exclusions are listed under "What Legacy ZDR does not cover". Coverage also presumes that Anthropic has enabled Legacy ZDR for the Azure subscription.